**Moving chats and sessions to another Claude Desktop install**

Users can carry a computer's chats, Cowork tasks and Code sessions to a different install as a zip file, exported under Settings > Import & export, if managed configuration permits it. Export is off by default, and the permission does nothing until `claudeAiImport.enabled` has also been set to `true`. Claude Desktop v1.32352.0 (2026-08-17) introduced the boolean subfield that grants the permission, `claudeAiImport.exportEnabled`. Both subfields turned on look like this in JSON:

```json
{"claudeAiImport": {"enabled": true, "exportEnabled": true}}
```